Error rate across an incident window, pages per day across a rotation, latency by region: in cases like these, where a trend or comparison makes the point, the guidance is to show rather than describe. Claude is instructed to post an image captioned in one line (window, source, takeaway), to mark onset, change and mitigation on incident timelines, to fall back on a compact table if images can't render, and never to chart for decoration. The instruction belongs to the claude-tag-oncall plugin for @Claude Tag in Slack, and the charts are rendered with the built-in `dataviz` skill.